Freelancer Dele wants a refactoring agent that respects two sets of habits at once: the personal preferences in his home folder and the conventions his client keeps in the repository.

The Claude Agent SDK handles this through its setting sources option. The `"user"` source loads from `~/.claude/`, and the `"project"` source loads from `./.claude/` in the working directory. Together they give the agent CLAUDE.md instructions, skills, hooks, and permissions from both locations. In Python:

```python
from claude_agent_sdk import query, ClaudeAgentOptions
import asyncio

async def main():
    async for message in query(
        prompt="Help me refactor the auth module",
        options=ClaudeAgentOptions(
            setting_sources=["user", "project"],
            allowed_tools=["Read", "Edit", "Bash"],
        ),
    ):
        print(message)

asyncio.run(main())
```

In TypeScript, Dele would import `query` from `@anthropic-ai/claude-agent-sdk` and pass:

```typescript
options: {
  settingSources: ["user", "project"],
  allowedTools: ["Read", "Edit", "Bash"]
}
```